**Your own CA and Your own server certificate: which constraint points where**

**Your own CA** is the certificate option for a Claude Enterprise MCP tunnel deployment that can't have a setup token or has no access to `api.anthropic.com`. **Your own server certificate** is required when the stack is deployed with `kubectl apply` or Kustomize. When several clusters share a single certificate authority (CA), either of these two options works, and **Setup token** does not.